Users of a project-management copilot can connect their issue tracker at any moment, often twenty turns into a chat. The tracker is exposed as an MCP server, and the developer wants its tools to appear without rewriting the `tools` array and disturbing the model's preserved thinking.

On the Claude API, an MCP connector server can be added by value. She sends two beta headers: `inline-tools-2026-09-15`, which allows tool definitions inside an appended `role: "system"` message, and `mcp-client-2026-09-15`. With both present, the `definition` in the `tool_addition` block can be an `mcp_toolset`. The connection details do not move into the message; they stay in the request's `mcp_servers` field.

The `mcp-client-2026-09-15` header is available on the Claude API and Claude Models on Google Cloud (Anthropic managed), and it is sent in place of `mcp-client-2025-11-20`.